# Worked example: a 403 when testing a Claude Tag AWS role from a direct message

An admin has connected an IAM role to Claude Tag, so that Claude can sign in to AWS with a short-lived identity token, and has listed `sts.amazonaws.com` under the connection's **Allowed hosts** for the check. She opens a direct message with `@Claude` in Slack and sends this:

```text
@Claude Connectivity check for this channel's AWS connection. Please run exactly:

curl -sS -o /tmp/resp.txt -w '%{http_code}' 'https://sts.amazonaws.com/?Action=GetCallerIdentity&Version=2011-06-15'

and tell me the HTTP status code it prints and, only if it is not 200, the first 200 characters of /tmp/resp.txt.
```

Claude reports HTTP 403, with a reason that begins:

```text
request blocked: federated connections work only in agent sessions
```

That reason points to where the request came from. A direct message with `@Claude` is a personal session, which runs under a person's own account. An AWS role connection is a federated connection, and federated connections work only in agent sessions, such as a Slack channel. An agent is Claude's identity in one Slack channel, and the identity token names the organization and the agent making the request.

To retest, she picks a Slack channel where the role's connection applies, meaning a channel covered by the access bundle that holds the role. She starts a new thread there and sends the same prompt. This time the status is 200, which means the sign-in worked.

One cleanup step remains. She removes `sts.amazonaws.com` from **Allowed hosts**, because while it is listed Claude can send any STS request signed with the role's credentials. If the role is allowed to assume another role, the credentials AWS returns are readable in Claude's sandbox.